# Briefing: error responses from the Claude Tag Slack Channels endpoints

The Claude API's beta endpoints under `/v1/organizations/claude_tag/slack_channels` manage Slack channels for Claude Tag. The failures below are grouped by status code.

**404**

- Set Up (POST on the base path) returns 404 when Claude's Slack app cannot confirm with Slack, before setup, that the channel is in the workspace, unarchived and visible to the app.
- List (GET on the base path) returns 404 for a workspace that the organization owns only through a Slack Enterprise Grid, until it is set up.
- A removed channel's identifier returns 404 from the moment the Remove request (DELETE `/v1/organizations/claude_tag/slack_channels/{id}`) returns, so removing it a second time gives 404 too.

**400**

- Remove is refused with `error.details.error_code` `slack_channel_enabled` as long as `enabled` resolves to `true` for the channel, meaning the value that a read with `include_inherited=true` reports. Setting `enabled` to `false` on the channel clears the way. The check exists to stop a channel in use from being removed by mistake.
- Remove also answers 400 for a group direct message and for a channel holding configuration that this API does not manage.

**503**

- List with `include_inherited=true` fills each channel's `settings` with what applies in it, and it fails with 503 rather than resolve against a settings level that could not be read. Its `page` cursor works only on a request with the same `include_inherited`.

**A refusal that leaves a channel behind**

Set Up applies any `settings` as an update would, in a second step after setup. When that step is refused, the caller receives the refusal, the channel stays set up with all settings unset, and `details.slack_channel_id` in the error gives its identifier.